Where an applicant lives can stand in for race and class, and what an applicant is called can stand in for ethnicity, gender and national origin. Graduation years, age and impressions that someone is a "digital native" amount to age discrimination directly, while a photo, pronouns and gender are protected and have no bearing on the job. For these reasons Anthropic's hiring-screener skill, in the small-business plugin, bars Claude from scoring, ranking, remarking on or ordering candidates by any of them. Whether a commute is workable stays the applicant's call.